Someone who has thoughts or suggestions after using Claude can put them in writing and send them to Anthropic. A user who noticed Claude giving an incorrect or misleading answer, for example, might want to describe the experience in their own words, beyond pressing the thumbs down button on that response. The address for such messages is feedback@anthropic.com.